Close calls get run again, whichever side of the line they land on. In an eval-driven search for a cheaper Claude model tier and effort setting, a slim pass is not promoted to incumbent, and does not reset the cost to beat (c*), until it has at least two runs. A slim miss does not push the search to higher effort until it has been repeated. What counts as close in the model × effort cost walk is any margin from the quality floor that falls inside the noise bar.